**When the Claude Code command-line tool can't send messages in Claude for Government**

A member whose messages don't go through from the command line, while sessions signed in through Claude Desktop still work, may be on a version earlier than 2.1.308. Updating to 2.1.308 or later meets the requirement. It comes from a breaking change in Claude for Government release 2026.11.12.1, which made that number the lowest Claude Code command-line tool version the gateway would accept.